`message_delta` events in a Claude Messages API stream indicate top-level changes to the final `Message` object, and a stream has one or more of them. The token counts shown in their `usage` field are cumulative. Each count is a running total, so code should not add the figures from separate `message_delta` events together.